# Design note: what stays and what goes on a Claude Desktop on 3P device

Files from Claude Desktop on third-party (3P) have different lifetimes depending on where they are written. A cleanup plan has to treat three groups separately.

**User-facing files in the home directory.** The app writes live artifacts, which are interactive pages, and the instructions of scheduled tasks to `~/Claude/`. Legacy installs use `~/Documents/Claude/`. Users can browse the folder directly, and deleting the application-data directory leaves it in place. Project files join it in newer versions: in Claude Desktop 20.3155.0 or later, and in 19.56994.0 or later where project chats are on, files added to a project go by default to a folder for that project under `~/Claude/Projects/`.

**Logs.** Windows and Linux keep logs under the application-data directory, so collect them before deleting it. macOS puts them elsewhere, in `~/Library/Logs/Claude-3p/`. The set consists of `main.log` for application and configuration-validation events, `ssh.log` for SSH connections, `cowork_vm_node.log` for sandbox VM activity, `claude.ai-web.log` for renderer events, and `mcp.log` / `mcp-server-<name>.log` for MCP connections.

**Idle sessions.** Administrators can set retention so that the app deletes idle sessions automatically, and a deleted session can't be recovered. The `sessionRetentionHold` key no longer shields anyone from this: Claude Desktop stopped reading it on December 17, 2026, and it deletes the idle sessions of users whom the key covered under the periods set for them. Any configuration that still contains the key, such as one that keeps sessions under a legal hold, must have it replaced now.